**`allowed_roots` already includes memory stores under `EnvironmentWorker`**

`allowed_roots` (TypeScript: `allowedRoots`; Go: `AllowedRoots`) is the `AgentToolContext` list of directories, besides the working directory, that the file tools can reach on a self-hosted Claude Managed Agents worker (beta). When `EnvironmentWorker` serves the session, it inserts the session's memory store directories into that list on its own. A local store copy such as `/mnt/memory/user-preferences/` therefore needs no entry from you.